More than 10 million trades a day depend on models, systems and strategies built by 2,000 people who write code in engineering, trading and research roles across APAC, the US and EMEA. Those figures, given in an Anthropic customer case study, describe a Claude Code user that supplies liquidity with its own capital on over 100 exchanges. The company is Optiver, the technology- and research-driven global trading firm founded in Amsterdam in 1986 on the European Options Exchange floor.